`ant auth login` signs the Anthropic CLI (`ant`) in to the Claude API through OAuth. The command opens a browser, exchanges the result for a short-lived token, and saves a profile, which is a stored set of settings and tokens. No static API key has to be managed. Adding `--no-browser` adapts the flow to a remote host with no browser: the authorize URL is printed, and the code is entered back in the terminal.

```sh
ant auth login
ant auth login --no-browser   # remote host without a browser
```